Suppose a product backlog holds a defect to repair, a single function to write, a dataset to examine, and an agent that has to call tools. Each item has clear boundaries, and each matches a typical use of Claude Sonnet 5.6. Content creation and visual understanding are on the same list. The qualifier that ties them together is "well-scoped": the model is built for well-scoped work across coding, agents, and enterprise tasks.